`ProspectorContact` is the object that the Common Room plugin's contact-research skill searches for people who have no record in the user's Common Room workspace. The filters are `fullName` `like` the name and `companyDomain` `eq` the company's domain, and the requested properties are `title`, `companyName`, `seniority` and `linkedInHandle`. Reading Prospector adds nothing to the workspace. If several people match, the skill has Claude show them and ask which one; if nobody is found, Claude says so and offers a web search on the name and company.